Field reports from three branch schools reached Amara, the district's IT lead, on the same morning. Their Windows classroom app failed to sign in to Zoom with codes 4, 5 and 7, and she has to decide whom to send where.

The numbers are `AuthResult` codes returned by Zoom Windows SDK authentication. The Zoom plugin in Anthropic's knowledge-work-plugins repository tabulates them. Code 4 is `AUTHRET_OVERTIME`, a request timeout, and the advice is to check the network. Code 5 is `AUTHRET_NETWORKISSUE`, a network problem, for which the table says to check the firewall and internet. Code 7 is `AUTHRET_CLIENT_INCOMPATIBLE`, an SDK version mismatch that is solved by updating the SDK.

Following that table, Amara assigns her network technician to the schools reporting 4 and 5. The school reporting 7 goes to the app's developer, who needs to update the SDK.